A graduate student studying bike-share use has several questions and one dataset. How long do rides last? Does temperature move with ridership? Which districts ride most, and where do trips flow?

The chart guide in the create-viz skill of Anthropic's Data Analyst plugin matches each kind of data relationship to a chart:

| Relationship | Recommended chart |
|---|---|
| Distribution of values | Histogram or box plot |
| Correlation between two variables | Scatter plot |
| Two-variable comparison over time | Dual-axis line or grouped bar |
| Geographic data | Choropleth map |
| Flow or process | Sankey diagram |
| Matrix of relationships | Heatmap |

Ride lengths are a distribution, so they get a histogram or box plot. Temperature against ridership gets a scatter plot, districts get a choropleth (a map shaded by region), and trip flows get a Sankey diagram. Claude draws on this guide when the student names no chart type.